Some ways of adding a file to claude.ai leave Anthropic with no recorded answer about the file's Microsoft Purview classification. The same can result from an upload that predates labels being on, or from an organization that doesn't receive labels under the Claude Enterprise beta. In none of these situations is the file shown to be unlabeled, because it may still carry a sensitivity label. The Compliance API expresses this state by leaving out `purview_sensitivity_labels` or returning it as `null`.